**A "save draft" button that shouldn't call the API**

A developer at an online marketplace is designing a screen where reviewers record findings about flagged seller-assistant conversations. The plan has a junior reviewer submit a preliminary answer to Anthropic, and a senior reviewer amend it the next day if needed.

That workflow doesn't fit the Safety Cases API (beta, part of the Compliance API). A Safety Case is a case that Anthropic sends an organization to investigate, and sending a response closes it. Once the case is closed, the response can't be changed, so the junior reviewer's preliminary answer would become the final one.

The marketplace should keep drafts in its own database and let the senior reviewer edit them there. The tool calls the API a single time, after approval, and within 7 calendar days of the Safety Case's `created_at`. A confirmation step before that call suits an action that can't be revised.